**Picking a browser by the kind of work**

When the page you need help with is already on screen in Chrome, with your existing logins, the fitting option is Claude in Chrome, an extension you have to install first. When you'd rather delegate the browsing entirely and skip any setup, the fitting option is the built-in browser in Claude Desktop. Its accounts are those you log in to inside it or bring in through import.